`traces.max_content_bytes` is a field in the Admin API request that creates a telemetry destination, the configuration that sends Claude API OpenTelemetry spans to your observability platform. Its value is a size in bytes, and it should be one that your platform accepts. The spelling varies with the SDK language: C# and Go use `Traces.MaxContentBytes`, while Java and PHP use `traces.maxContentBytes`.